The `zoom-oauth` skill of the Zoom plugin for Claude lists the prerequisites for Zoom OAuth. The first is a Zoom app created in the Zoom Marketplace, at marketplace.zoom.us. The second is that app's Client ID and Client Secret. A third item applies to one case: Server-to-Server OAuth, abbreviated S2S OAuth, also needs the Account ID.